**I wrote an alert that fires whenever the Purview result on an upload is `found`. It's going off for files that have no label. What did I get wrong?**

The rule tests `type` alone. On the `claude_project_document_uploaded` activity in the Compliance API feed (`GET /v1/compliance/activities`), `purview_sensitivity_labels` reports the Microsoft Purview sensitivity labels of the uploaded file, and a `type` of `found` does not by itself mean that a label was there.

`found` with an empty `labels` means no label was found in the file, and it is the only result that means so. To catch labeled files, your rule must test the entries of `labels` as well as `type`. Keep in mind that the values come from unsigned text inside the file, so a match is a signal and not proof of classification.